Mireille runs the tooling for a small translation agency and wants to package her team's review routines into something every colleague's Claude Code can load. She has an idea but no plan, and she worries about skipping steps and ending up with something half-built.

The `/plugin-dev:create-plugin` command covers this case. It belongs to the plugin-dev toolkit in the anthropics/claude-plugins-official GitHub repository and guides the user through building a Claude Code plugin end to end, from the first concept to a tested implementation.

The command works in a fixed order: understand the requirements, design the components, clarify the details, implement them following best practices, validate, and test. Mireille runs the command, answers the questions Claude asks, and moves through each stage instead of improvising the sequence herself.